After a migration to the Enterprise Admin Console, a Windows administrator at an insurance broker gets a puzzling ticket. One laptop opens standard Claude Desktop and follows none of the organization's console settings. His cleanup script had blanked the old policy values without deleting them.

Migration requires removing the Claude Desktop configuration profile or registry policy, including one that carries only bootstrap keys. The keys must be deleted and not left empty; in the Windows registry, that means deleting the values. For example, if only an empty `bootstrapUrl` is left, the app ignores the admin console and opens standard Claude Desktop.

On Windows, he should check both locations:

```
HKLM\SOFTWARE\Policies\Claude
HKCU\SOFTWARE\Policies\Claude
```

A profile that sets only app-behavior keys and `forceLoginOrgUUID` can stay, and devices that need a network proxy keep the network proxy keys.